**Update Bundle Domain (Claude API, beta)**

Update Bundle Domain is a beta endpoint among the organization-level Claude Tag endpoints of the Claude API. Its job is to change a Bundle Domain that already exists. A Bundle Domain is a network rule of a Bundle that allows or blocks requests in the sessions that can use that Bundle. After the change, the rule still has the identifier it had before.

```
POST /v1/organizations/claude_tag/bundles/{bundle_id}/domains/{domain_id}
```